A travel-itinerary agent keeps being told it hasn't asked for guidance even though it did so a turn earlier. Its developer searches the reply text for the word "advisor" and resets the result each turn. With the advisor tool (beta on the Claude Messages API, header `advisor-tool-2026-03-01`), an executor model consults a stronger advisor model, and that call has a structured marker: a `server_tool_use` block named `advisor` in the response content.

Check for that block, and keep the flag across turns. In Python:

```python
advisor_called = False  # set once, before the agent loop

# after each response
advisor_called = advisor_called or any(
    block.type == "server_tool_use" and block.name == "advisor"
    for block in response.content
)
```

The `advisor_called or` part keeps the flag true after the first call, so a later turn without one doesn't clear it. The loop then sends its reminder only while the flag is false.